A recruiting platform drafts job postings with the Claude API. After estimating possible savings, the engineer finds that switching to a cheaper model tops the list, so he opens a ticket to do that first.

His list is ranked by savings ceiling, the most each change could save, and that ranking is not the order of application. Application follows a fixed sequence. Free wins come first because they cut cost without lowering output quality: prompt caching leads and stays on permanently, and the group also includes input-token hygiene, loop hygiene, output-token hygiene and batch processing. Tradeoffs come last: budgets, effort, model choice and multi-model architectures. Each of those changes what the model can do, and overshooting costs quality. He therefore labels the list as ranked by savings ceiling, begins with caching, and holds the model switch until its quality cost is measured and explicitly accepted.